The operations lead at a small logistics firm wrote a skill for drafting shipment-delay notices some months ago. Its output seems uneven from one run to the next, and he cannot say whether a recent edit made it better or worse. He wonders which tool fits this kind of problem. The Skill Creator plugin in the Claude marketplace names four situations it is meant for: when users want to create a skill from scratch, update or optimize an existing skill, run evals to test a skill, or benchmark skill performance with variance analysis. Three of them match his case. He can run evals, meaning tests of the skill, and benchmark it with variance analysis to look at how much its results vary. He can then update or optimize it. The fourth, building from scratch, applies when his team needs a new skill.